# Three kinds of tool and their events

An agent in Claude Managed Agents (beta) can call prebuilt agent tools, tools on an MCP server, and custom tools that you supply. Each kind has its own events.

**Prebuilt tools** include bash and file operations. A call appears as `agent.tool_use`, and the result of running it appears as `agent.tool_result`. Sessions with `self_hosted` environments add a duty: your integration is responsible for providing the `agent_toolset` results, through the `user.tool_result` event. That event applies to no other kind of session, and the SDK helpers and the CLI handle it automatically.

**MCP tools** follow a parallel pair, `agent.mcp_tool_use` for the call and `agent.mcp_tool_result` for the result.

Both `agent.tool_use` and `agent.mcp_tool_use` record how the call was evaluated. They carry `evaluated_permission` and usually also `evaluation`, so a handler should tolerate the absence of the second field. Java and PHP spell the first field `evaluatedPermission`, while C# and Go spell it `EvaluatedPermission`.

**Custom tools** need an answer from your application. The event `agent.custom_tool_use` says that the agent called one of them, and if the call is allowed you respond with `user.custom_tool_result`.

Confirmation cuts across all three kinds. When a permission policy requires it, `user.tool_confirmation` approves or denies the call, whether it targets an agent tool, an MCP tool, or a custom tool. The three user events therefore answer different needs: `user.tool_confirmation` gives a decision, `user.custom_tool_result` gives your own tool's output, and `user.tool_result` gives prebuilt tool output in self-hosted sessions.